**Moving a Zoom Room versus editing its profile**

Editing a Zoom Room's profile and changing where the room is located map to two different granular OAuth scopes. Profile edits use `zoom_rooms:update:room`, while location changes have a dedicated scope built on the resource `room_location`, ending in `:admin` or `:master`.

```text
zoom_rooms:update:room:admin            Update a Zoom Room profile
zoom_rooms:update:room_location:admin   Change a Zoom Room's location
```

The partner-built Zoom plugin in Anthropic's knowledge-work-plugins repository lists the second scope under the endpoint named Change a Zoom Room's location, in its OAuth reference file `granular-scopes.md`.